**How an allowlisted agent ends up at `127.0.0.1`**

An agent limited to a short list of public sites can still land on `127.0.0.1` or `localhost`, on a private network range, or on a link-local address like `169.254.169.254`, which serves cloud metadata. The route is indirect: a server redirects the browser, or Claude clicks a link that points there. Neither event is a `navigate` call, and `navigate` URLs are all that the URL policy of the beta browser toolset checks in Anthropic's Python and TypeScript SDKs.